`client.Beta.Sessions.Resources` is the namespace of the Anthropic Go SDK that manages resources, such as attached files, on a Claude Managed Agents (beta) session that already exists. It offers three methods for this. `Add` attaches an additional file, `List` shows what is attached, and `Delete` detaches one resource. Because of these methods, the set of files given in `Resources` at session creation can change later.